Every post from a heating and cooling company says "book now," and the owner senses people have tuned out.

The social-content-engine skill in Anthropic's Small Business plugin holds that a calendar that is all promotion stops working. It aims roughly for this theme mix: 40% useful posts that teach something ("What that rattling noise usually means"), 30% proof showing real work and real customers (a finished install, before and after), 20% offer, the actual ask ("Tune-up slots for July are open"), and 10% people, meaning who the owner is (a new tech joining the crew). According to the skill, proof rows are the ones owners underuse and the ones that perform. That is why it has Claude ask the owner for job photos.